Mei wrote a Python tool with `FastMCP` so that accountants could hand invoices to her bookkeeping product from Claude. The tool returns a dictionary that holds a signed storage URL, but nothing ever lands in her bucket.

What she returned is an upload request, the reply that tells Claude where to send a file under the experimental MCP extension `io.modelcontextprotocol/files`. Two high-level Python classes don't pass it through. `FastMCP` in `fastmcp` 4.0.10 and `MCPServer` in `mcp` 2.3.0 both turn an upload request that a tool returns as a dictionary into an ordinary result, so Claude sends no file. Switching from one to the other won't help her.

Mei should use the low-level `Server` in the Python MCP SDK, which Anthropic's sample ran with on `mcp` 2.3.0:

```python
from mcp.server.lowlevel import Server
```

Her handlers then return dictionaries that include `resultType`.